Which Claude Code tool checks a plugin depends on the question being asked. For syntax and schema errors in the plugin's files, use `claude plugin validate`. To iterate on a single skill without leaving a Claude Code conversation, use the skill-creator plugin, whose cases live in `evals/evals.json`. To test the plugin's behavior against scored cases, use `claude plugin eval`. Cases don't carry over between those last two tools: neither one can read case files written for the other.